A regional gym chain has hired Dev as its first marketer, and his manager asks two questions on day one: who else is competing for the same members, and what are they advertising right now?

The Hermoso Ad Research plugin in the Claude marketplace covers both steps. It can find a brand's competitors, and it can read those competitors' running ads in three ad libraries: Meta, Google and LinkedIn. Dev can begin with the gym's brand, get a list of rivals, and then look at the ads each one currently has running in those libraries. The competitor lists are written by an AI model run by Hermoso AI. The plugin is read-only and requires a Hermoso account, which is free to start.